# FAQ: network access in Claude Code cloud environments

**GitHub works in my cloud session, so why is another host unreachable?**
Outbound traffic through a cloud session's network is filtered to the allowlist of its cloud environment. GitHub operations use a separate channel, as does MCP connector traffic. Both can stay healthy while a host that is missing from the allowlist is blocked.

**Where do I add a host to an environment I own?**
Use the **Edit cloud environment** dialog. You can open it from the environment selector where cloud sessions start or from a cloud scheduled task's form. Under **Network access**, choose **Limited**, type the domain into **Allowed domains** (one domain per line), and click **Save changes**.

**How do I keep package registries reachable alongside my own domains?**
Check **Allow package managers** in the same dialog. It permits the default allowlist in addition to the domains you entered.

**Can I remove the restriction altogether?**
Choosing **Full** in place of **Limited** gives the environment unrestricted access.

**When does a saved change apply?**
The updated allowlist is used by the next run.

**Why can't I edit the environment I selected?**
It is probably organization-shared, and such environments open read-only in the selector. Ask an Owner to change the network access. Owners do this on the **Cloud environments** page in admin settings at https://claude.ai/admin-settings.

**Do these editing steps hold for every organization?**
No. If your organization has the unified HIPAA configuration applied, skip them and use the network access procedure for that configuration.